"Remove access" takes a member out of a private classic project in Claude on Team and Enterprise plans. It is available to a project member with "Can edit" permission, who opens the project's "Share" menu, clicks the role shown to the right of the member's name, and selects "Remove access". Once removed, that person can no longer access the project or its content.